**I went hunting in Data retention settings for the EFS agreement and came up empty. Wrong place?**

Wrong page. The Data retention page is where you later add storage and turn Enterprise Frontier Safeguards (EFS, in beta) on for a workspace. The terms live on the Claude Console's Programs page, https://platform.claude.com/settings/programs: find the **Enterprise Frontier Safeguards** card and click **Accept terms**. Should that button be missing, click **Open Verification Portal** on the same page and use **Accept terms** in the portal, which can first have you confirm the program requirements. On Claude Platform on AWS, sign in with the Admin role from the AWS Console beforehand, and remember that accepting turns on the Compliance API.